A 400 error that names `event_deltas` tells a Claude Managed Agents (beta) client that its live-preview opt-in is invalid. The parameter, repeated once per event type to preview, accepts two values: `agent.message` and `agent.thinking`. Any other value is rejected, and so is a request with more than 100 values. This Python call is valid:

```python
stream = client.beta.sessions.events.stream(
    session_id=session.id,
    event_deltas=["agent.message"],
)
```